# Decision guide: what to remove when you scale back Claude Science

Claude Science is made of plugins, and some of them list connectors, which let Claude use outside services. The connectors in question are PubMed, bioRxiv, ChEMBL, and Clinical Trials (for ClinicalTrials.gov). You may also have saved API keys for sites your plugins use. Plugins, connectors, and keys each have their own removal step, so match the action to your goal.

**You no longer need a plugin, but one of its connectors is still useful.** Remove the plugin and keep that connector. When you remove a plugin, you choose which of its connectors to remove as well, and Claude can go on using whichever ones you keep.

**You want a plugin and all of its connectors gone.** Choose every one of its connectors for removal when you remove the plugin.

**You are an Owner on a Team or Enterprise plan and want members to stop using the life sciences connectors.** Turning off **Life sciences**, or even all of Claude Science, isn't enough. Connectors that were added with **Claude Science: Life sciences** remain available to members afterward. Remove them in **Organization settings > Connectors**.

**You want Claude to stop using a saved key, or to use a different one.** Go to **Settings > Capabilities > Credentials**, where you can remove or replace it.

**You want the key itself to stop working.** Revoke it at the site it belongs to. Removing a key from Claude doesn't cancel it, and it stays valid at the site until you revoke it there.